A newsletter-sending app has Claude investigate why emails aren't going out. Claude requests a command that lists the shell's environment variables, and the output includes the mail server password. The app is about to send that text back unchanged.

With the Claude API's bash tool (`bash_20250124`), output reaches Claude only when the application returns it in a `tool_result` block in the next request. That gives the application a point of control: it should redact credentials and other secrets from command output before returning it to Claude. For the newsletter app, the steps are to run the command, replace the password in the captured text, and place the cleaned text in the block's `content`.

Redaction is an addition to isolation. The session should still run in a container or virtual machine as the least-privileged user that can do the work.